To re-assess risk on a matter, Claude needs the user's risk calibration, which lives in `CLAUDE.md`. Finding the matter's row calls for `matters/_log.yaml`, and a new entry goes into `matters/[slug]/history.md`. A fourth file, `matters/[slug]/matter.md`, is consulted for reference only and must not be rewritten. All four sit under `~/.claude/plugins/config/claude-for-legal/litigation-legal/`, and together they form the context loaded by `matter-update`, a skill of the litigation-legal plugin in anthropics/claude-for-legal.